**The second approval gate in `ncr-writeup`**

The second of two approval gates in the `ncr-writeup` skill of Claude for Manufacturing comes before anything reaches a customer. It covers the escape notification, the message telling a customer that suspect parts reached them. The skill drafts it automatically for speed, but the draft is shown and a person sends it; it never goes out unattended. The skill also writes nothing back to the ERP or to the quality system. The nonconformance report (NCR) is a document that the quality owner files.